Retrospective back-testing on historical data, automated evaluations, structured review by physicians, and controlled rollouts all take place before a deployment reaches broader use with partners. This staged validation process is applied to each deployment of the Claude-powered platform that finds patients eligible for evidence-based treatments, as described in Anthropic's customer story about the University of Texas System and the company behind the platform, Qualified Health.